Account lookup in connector sign-up with Claude (beta) runs by `sub` first and by email address second, and an email match can require the person to log in before you go on. It follows earlier checks on the callback from Claude's approval page: your authorization server finds Claude's request by `state`, checks `iss`, exchanges the code and validates the ID token. A server that resets the session at login must carry Claude's saved request into the new session.